New code that calls the Claude Skills API to manage Agent Skills needs no beta header at all, and it gets the current response shapes. Older code is not forced to change either, as moving over is optional: its requests still succeed and still return beta-shaped responses. What separates the two cases is one header. Sending `anthropic-beta: skills-2025-10-02` keeps the beta shapes, and removing it switches those same requests to the current ones.